While tidying a shared Linux server, a university systems administrator finds notes telling lab members to start their research tool with this command:

```
claude-science
```

She assumes it can't be the discontinued desktop product, since the machine is a server and nobody's desktop. The assumption is wrong. The Claude Science desktop app was a separate app that ran either on a person's computer or on a Linux server, and it included the version run on a Linux server with the `claude-science` command. That app is closed: access ended on December 16, 2026, or January 8, 2027 for Enterprise.

The notes should instead point people to the current Claude Science, which is part of Claude and opens in a chat on web, desktop, or mobile. Lab members who used the server version can add a copy of their work to Claude at claude.ai/move-claude-science, which an admin may need to allow first on Team and Enterprise plans.